**Annotated listing: a hand-managed turn in the C# SDK tool runner**

The listing below loops over a tool runner (a beta feature of the C# SDK) created with `client.Beta.Messages.ToolRunner` and a tool named `getWeatherTool`. It handles each tool call in application code so that it can add an instruction after the result.

```csharp
await foreach (var message in runner)
{
    // (1)
    var toolUseBlock = message
        .Content.Select(block => block.TryPickToolUse(out var toolUse) ? toolUse : null)
        .FirstOrDefault(toolUse => toolUse is not null);

    // (2)
    if (message.StopReason != "tool_use" || toolUseBlock is null)
    {
        continue;
    }

    // (3)
    var toolResult = new BetaToolResultBlockParam(toolUseBlock.ID)
    {
        Content = await getWeatherTool.ExecuteAsync(toolUseBlock, default),
    };

    // (4)
    runner.PushMessages(
        new BetaAssistantMessageParam
        {
            Content = new BetaMessageContentParam(
                JsonSerializer.SerializeToElement(
                    message.Content.Select(block => block.Json).ToArray()
                )
            ),
        },
        new BetaUserMessageParam { Content = new List<BetaContentBlockParam> { toolResult } },
        new BetaUserMessageParam { Content = "Answer in one sentence." }
    );
}
```

**(1)** Each content block is tested with `TryPickToolUse`. Blocks of other kinds map to `null`, and `FirstOrDefault` keeps the first real tool call.

**(2)** A turn whose stop reason is not `tool_use`, or which holds no tool call, passes through untouched. Leaving the state alone lets the loop finish normally.

**(3)** This line is required. Once `PushMessages()` or `SetParams()` is called for a turn, the runner does not execute that turn's tool calls, so the application calls `ExecuteAsync` itself. The result block is constructed with `toolUseBlock.ID`.

**(4)** Three messages go in one call, in order. The first rebuilds the assistant turn by collecting each block's `Json` into an array, serializing it with `JsonSerializer.SerializeToElement` and wrapping it in `BetaMessageContentParam`. The second is a user message whose content list holds the tool result. The third is the follow-up. The first two must both be present, since the conversation makes no forward progress without the assistant message and its tool result.